Two product managers at different companies compare notes after each moved Claude Desktop from a cloud provider to Claude Enterprise. Nadia's projects still carry everything Claude had remembered about them, while Sam's projects started blank.

The cause is memory migration, which Anthropic turns on for an organization. Where it is on, as at Nadia's company, the migration copies memory and project memory word for word onto the same computer.

Where it is off, project memory doesn't migrate. A migrated project starts without the memory that Claude kept for it in Claude (third-party), the app on the cloud provider. Sam can't recover it from **Notes from Cowork** in **Settings > Privacy > Import**, because that item doesn't include project memory. The original data isn't changed or deleted by the migration.